Chats that seem to vanish after someone creates or joins a Claude organization may simply belong to a different email address. A Team plan has to be created with a work address, while earlier work might sit under a Gmail login, along with any subscription. Clicking your initials or name in the lower left corner shows the current address; if it differs, click "Log out" and sign in with the old one. Migration won't bridge two addresses, and an account's email address is fixed.